**Q: Our identity provider's IP allowlist blocks Anthropic. How does that change adding a tunneled MCP server as a connector in Claude Enterprise?**

It depends on whether the OAuth authorization server has a route on the MCP tunnel, meaning a named entry in the proxy config that points to it. The same logic applies when the authorization server is inside your network. Two cases replace the standard steps under **Organization settings > Connectors**:

- **No route on the tunnel:** Set up OAuth sign-in through the tunnel instead.
- **A route, but no split metadata:** Set the Tunnel OAuth configuration instead.

With both a route and split metadata, the standard steps remain, provided that `authorization_servers` in the MCP server's `/.well-known/oauth-protected-resource` lists the route's hostname. Otherwise, sign-in can fail.